**`mcp dev`: starting the MCP Inspector**

The `mcp dev` command launches the MCP Inspector, the browser-based testing tool included in the Python SDK for the Model Context Protocol (MCP). It takes the server file as its argument:

```bash
mcp dev mcp_server.py
```

Here `mcp_server.py` is the file that holds the MCP server. The project's Python environment must be activated before the command is run, and the project's README gives the exact activation command.